**Q: Surely the user profile ID alone steers data to my customer's bucket, whichever workspace I call from?**

The workspace matters as well. Under Enterprise Frontier Safeguards (EFS) on Claude Platform, once you've verified a customer's own bucket with test requests, send that customer's requests through the workspace linked to them, and include their user profile ID on every request.

An unlinked workspace also accepts the customer's requests, so a successful call doesn't show that the routing is right. That workspace applies its own key, bucket, and retention settings to their data. If the customer already has traffic running elsewhere when you create a new linked workspace, move that traffic to it.